`amount`, the field inside `max_list_cost` of a Claude Managed Agents session budget, gives the spend cap in cents and not in dollars: `"50"` is fifty cents and `"500"` is $5. Its value must be an integer written as a string, greater than zero, with no leading zeros. Decimal forms such as `"25.00"` are rejected. The field takes a string instead of a number so that float rounding is never applied to the cap.

```json
{"type": "limit", "max_list_cost": {"amount": "500", "currency": "USD"}}
```